The staffing plan for a grain cooperative's safeguards rollout shows zero hours after launch day. Its developer expects the internal Claude assistant for crop contracts to need only a bucket in the cooperative's cloud account.

Enterprise Frontier Safeguards (EFS), a beta feature on Claude Platform, attaches an ongoing duty to that bucket. Customer-owned storage needs Anthropic Human Review to be off, so people at the cooperative must review Safety Cases themselves. The plan has to name those reviewers and give them time.

The developer also has to settle who uses the bucket. It should be planned for one Anthropic organization only, so the cooperative's seed subsidiary, which has its own Anthropic organization, is left out of this bucket's plan. Using customer-owned storage can also turn on Access Transparency permanently.